**Q: Estimated cost display in Claude Desktop on 3P: which keys?**

There are three, and all of them sit in the Connection category of the managed configuration for Claude Desktop on 3P (third-party). `inferenceModelPricingEnabled` appears in the app as "Show estimated cost". `inferenceModelPricingMultiplier` is named "Price multiplier", and `inferenceModelPricing` is named "Model pricing". The names share a prefix, so copy them exactly.

Each of the three carries the Admin Console badge, meaning it also works with Admin Console deployments. An MDM profile, the local configuration file and a bootstrap server are the other ways to supply a key, unless a label on that key's entry says otherwise.